Five qualities mark a well-designed question in an interactive Claude Code slash command: unambiguous wording, a concise header label, helpful options whose labels are clear and whose descriptions explain trade-offs, an appropriate number of options and questions, and an order in which questions flow naturally. They apply to AskUserQuestion, the tool a command uses to prompt the user with choices. The list is the Question Design guidance in `interactive-commands.md`, a reference belonging to the command-development skill of the plugin-dev plugin in the anthropics/claude-plugins-official repository.